**I logged in with `ant auth login` and even set `ANTHROPIC_PROFILE`, but the Anthropic Terraform provider seems to be using some other credential. There's no warning. What's going on?**

Check your shell for an exported `ANTHROPIC_API_KEY` or `ANTHROPIC_AUTH_TOKEN`. For the `anthropics/anthropic` provider (beta) on the Claude API, either variable wins over every profile, and it does so silently. The one exception is a provider block that sets `profile` itself.

That gives you two fixes. Unset the variable, or name the profile in the block:

```hcl
variable "organization_id" {
  type = string
}

provider "anthropic" {
  organization_id = var.organization_id
  profile         = "default"
}
```

Replace `default` with the name of the profile you want Terraform to use.